Five kinds of objects, namely portals, projects, task lists, tasks and phases, are covered by a single set of 24 tools that Claude can call through MCP (Model Context Protocol). The total breaks down as 2 for portals, 6 for projects, 6 for task lists, 5 for tasks and 5 for phases. This tool set belongs to the Zoho Projects plugin in the Claude marketplace, which lets Claude control Zoho Projects data and task operations.